# Change request: switching off MCP connector access

**What changes.** An organization admin turns off **Allow access to the MCP connector** on the **Capabilities** page of the Claude Console (https://platform.claude.com/settings/capabilities). The MCP connector is the beta Claude Platform feature that connects requests to remote Model Context Protocol (MCP) servers without a separate MCP client.

**Current state.** The setting is on, which is its default.

**Timing.** A change can take up to an hour to apply. Schedule the verification step at least an hour after the admin makes the change, because earlier results may still reflect the old value.

**Platforms in scope.**

| Platform | MCP connector | Organization setting |
| --- | --- | --- |
| Claude API | beta | available |
| Claude Platform on AWS | beta | available |
| Claude Models on Google Cloud (Anthropic managed) | beta | available |
| Microsoft Foundry | beta | not available |

**Expected impact once the change applies.**

- Claude Managed Agents: sessions can't use MCP servers.
- Message Batches API: each request in a batch that includes the `mcp_servers` parameter gets an `errored` result. With the setting on, batches accept `mcp_servers`, and their MCP tool calls are priced the same as those in regular Messages API requests.
- Messages API: requests that include `mcp_servers` fail.

**Out of scope.** MCP clients that our developers run themselves are not affected. The setting governs the connector only, so it leaves those clients running.

**Before approval.** Owners of Managed Agents that declare MCP servers should confirm which agents depend on them. Owners of batch jobs should list the requests that carry `mcp_servers`.

**Rollback.** The admin turns the same setting back on and again allows up to an hour for it to apply.